A `text` block placed after the last `tool_result`, inside the same `user` message, is how a Messages API application relays user input to Claude Sonnet 5.5 and Claude Haiku 5.5 during an agentic loop. It carries whatever the user typed while the model was working, and it takes the place of a mid-conversation `role: "system"` message for that purpose.

```json
{
  "role": "user",
  "content": [
    { "type": "tool_result", "tool_use_id": "toolu_01", "content": "12 passed, 0 failed" },
    { "type": "text", "text": "Also update the changelog before you finish." }
  ]
}
```